**What happens to our bill if we step up or down from Claude Opus 5.5?**

*Chatty version: we like the model, but half the team wants something cheaper and the other half wants to try Fable. I just want the ratios.*

Start from Claude Opus 5.5 at $4 input and $20 output per million tokens. Claude Fable 5.2 doubles both rates, at $8 / $40. Claude Sonnet 5.6 halves them, at $2 / $10. Claude Haiku 5.5 starts from $0.10 / $0.50, and the word "from" matters: that is a starting price, so check the full price list before budgeting. These are base prices.

Capacity limits stay put whichever way you go. All four models have a 1M-token context window and a 128K maximum output on the synchronous Messages API.